A valuation workbook that arrives with a note such as "Use Excel Data Table feature (Data → What-If Analysis → Data Table) to populate sensitivity tables" forces its user to finish the job by hand. The model cannot be used straight away and is not ready for a client. Avoiding this means treating a sensitivity table as an ordinary grid where each cell has its own formula, with Excel's Data Table tool ruled out. Claude is given this definition by the dcf-model skill, the discounted cash flow skill in Anthropic's anthropics/financial-services repository.